**How response JSON can end up in Java logs**

Logging an error message from the Claude Java SDK can write Claude's JSON response into the log. This happens with structured outputs when turning the JSON into a Java class instance fails, because the SDK includes the response in the message as a diagnostic aid. Applications whose responses might carry sensitive information should redact those details or skip direct logging. These failures are called conversion errors.